**Q: I'm new to all this and building a Zoom meeting bot on Linux that will sit in meetings from other people's accounts. A colleague said the App Privilege Token is the one meant for bots. Is that right?**

Your colleague is right. The Meeting SDK Linux reference in the partner-built Zoom plugin for Claude (anthropics/knowledge-work-plugins repository) marks the App Privilege Token, which it labels OBF, as "Recommended for bots." The choice matters because, according to that reference, apps joining meetings outside their own account must be authorized beginning March 2, 2026. It also lists the ZAK Token (Zoom Access Key) and the On Behalf Token, the latter for specific use cases, but the bot recommendation goes to the App Privilege Token.